**Q: I heard Claude has some kind of Zoom add-on. Would it help with a Windows app built on the Zoom Video SDK that keeps breaking?**

It's aimed at that kind of problem. The Zoom plugin lives at `partner-built/zoom-plugin` in Anthropic's `knowledge-work-plugins` GitHub repository, and it is a Claude plugin for planning, building and debugging Zoom integrations. Its `video-sdk` skill includes a file titled "Common Issues", which is a quick diagnostic guide for Zoom Video SDK problems on Windows. That guide pairs symptoms with likely causes and solutions, lists the SDK's error codes and video subscription failure reasons, and walks through session, video and audio problems with C++ fixes.